**Q: A backup is a backup, so I should be able to drop `data/` back in place and bring up the containers. Anything wrong with that plan for a Claude Enterprise MCP tunnel on Docker Compose?**

It misses a step. The server certificate inside the backup can already be expired, even when the backup counts as current. After losing all of `data/`, work in this order:

1. Restore `data/` with the same owner and mode that it had.
2. Update the server certificate. Copy in the current one if you supply your own, otherwise copy it from the first host on an added host, or renew it on the first host.
3. Create both containers again.

Research preview tunnels can use these steps only on release 3.0.0 or later.